An economist divides her time between a research bureau and a budget office. Each has its own group in the agency's Claude deployment, with different settings, and her manager asks an administrator to add her to both so that she can hop between them.

Claude for Government doesn't allow dual membership. The groups are organizations, meaning sets of users who share a pool of seats and a set of policies, and a user never belongs to more than one organization at a time. The agency has to decide which of the two organizations the economist belongs in. Routing rules determine which organization each person joins, and changing a rule can move someone who already has an account. She could be in the research bureau's organization now and the budget office's later, but never in both at once.